A no-code form builder lets customers pick a model from a dropdown. The developer is adding a toggle that makes the assistant find functions on demand, and wants to know which Opus and Sonnet choices may show it.

The toggle maps to Claude Platform's tool search tool, which loads tool definitions only when Claude discovers them. The supported Opus models are `claude-opus-5-6`, `claude-opus-5-5`, `claude-opus-5`, `claude-opus-4-8`, `claude-opus-4-7`, `claude-opus-4-6` and `claude-opus-4-5-20251101`. The supported Sonnet models are `claude-sonnet-5-6`, `claude-sonnet-5-5`, `claude-sonnet-5` and `claude-sonnet-4-6`.

Those eleven IDs can form the allowlist for the two families, and the Opus 4.5 entry includes its date suffix. When the toggle is on, the app adds `tool_search_tool_regex_20251119` or `tool_search_tool_bm25_20251119` to `tools` and sets `defer_loading: true` on the functions to hold back.